**Comparison: Store Calls and Session Calls in Managed Agents Memory**

Using a memory store in Claude Managed Agents involves two families of API calls, and each has its own beta header. A memory store is a persistent, workspace-scoped set of text documents, currently in public beta.

| | Store calls | Attaching to a session |
| --- | --- | --- |
| Python surface | `client.beta.memory_stores.*` | `client.beta.sessions.create` |
| Beta header | `agent-memory-2026-07-22` | `managed-agents-2026-04-01` |

For store calls the SDK supplies `agent-memory-2026-07-22` by itself. Adding `managed-agents-2026-04-01` on top is an error: with both headers present, a memory store request returns 400.

Attachment can look like a memory operation, since a store ID appears in it. The request is nevertheless made against sessions, so it keeps `managed-agents-2026-04-01`. In this Python call, `agent`, `environment` and `store` were created earlier:

```python
session = client.beta.sessions.create(
    agent=agent.id,
    environment_id=environment.id,
    resources=[
        {
            "type": "memory_store",
            "memory_store_id": store.id,
        }
    ],
)
```

The entry in `resources` causes the store to be mounted into the session's container as a directory on the filesystem. From then on the agent works with memories through its ordinary file tools, reading and writing files under the mount, and a system-prompt note informs it that the mount is present.

To choose the header, look at what the request operates on. A request on a memory store belongs under `agent-memory-2026-07-22` alone, and a session request that lists a store among its resources belongs under `managed-agents-2026-04-01`.